Because most metrics rise and fall with the daily cycle, the same absolute delta makes one claim at midnight and a different claim at peak. Absolutes therefore come with their load context. Percentages need a base as well: a figure such as −12% names its denominator within that sentence ("−12% *of what*"). Claude follows both rules for the volume graph, the one-metric-over-time chart defined in `references/charts.md` of claude-tag-oncall, the oncall plugin for @Claude Tag.